Combining context with prompts, executing multiple actions and driving several outcomes at once were the abilities that the Grafana Labs team came to see as necessary for observability challenges. Its earlier AI work had been narrower: first traditional forecasting and outlier detection, then generative AI that auto-summarized incidents or explained flame graphs. In Anthropic's Grafana case study, those tasks were called mostly "single prompt, single action, single outcome" by Maurice Rochau, the Senior Product Manager who described the staged evolution.